**Q: What does Claude Desktop do when my sign-in can't renew while I'm working over SSH?**

It keeps a notice up and can give you time to sign in. Claude Desktop v18.19841.1 (2026-12-01) improved sign-ins that can't renew themselves in third-party (3P) deployments in three ways:

- The notice at the bottom of the window stays until you sign in.
- A turn on an SSH host or in WSL can wait up to four minutes for an identity provider sign-in.
- Work left running on SSH hosts reconnects after you sign in at launch.

If the notice appears during a turn, sign in within that four-minute limit.